To save memory, a security-awareness newsletter's pipeline throws away its question list as soon as the bulk job is submitted. Later one answer is declined, and nobody can tell what was asked.

Results from Claude Message Batches don't include the original request. What each result does carry is the `custom_id`, the label given to the request, so the application must keep its own store keyed by that value. With the Anthropic Python SDK, a dict is enough:

```python
prompts = {
    "question-1": "How do I prevent buffer overflows in C?",
    "question-2": "What does a firewall do?",
}

for entry in client.messages.batches.results(batch_id):
    result = entry.result
    if result.type == "succeeded" and result.message.stop_reason == "refusal":
        original = prompts[entry.custom_id]
```

A `succeeded` result with the stop reason `refusal` is a request that a safety classifier declined. With `original` recovered, the pipeline can rebuild that request for another model.